**`crossSessionInbound` lookup order in Claude Code**

`crossSessionInbound` is the Claude Code setting that accepts, holds, or refuses incoming messages from other sessions. To find its value, Claude Code checks managed settings first, the `--settings` flag second, and user settings third, and it applies the first value it finds. If none of the three sets the key, a `hold` or `refuse` from the project replaces the default, under which Claude Code decides per message.